**Where the numbers come from in an MYOB business**

Seeing which customers owe money, and which balances are flagged at risk, means reading outstanding customer balances when a business keeps its books in MYOB. What the business owes comes from outstanding payables. Net profit, revenue and expenses come from the profit and loss report, broken down by month or quarter and comparable with the prior year. Sales invoice totals and standard payment terms are available too. The report-builder skill in Anthropic's Small Business plugin sets out this mapping, treats MYOB as read-only, and notes that its P&L and receivables match QuickBooks in shape.